A commercial lawyer at a B2B software vendor spends more time on customer paper than on statutes, and he wonders whether an AI governance tool will reflect that. The cold-start interview of the ai-governance-legal plugin, in Anthropic's claude-for-legal repository, counts contracts as part of a company's AI regulatory footprint. Under contractual requirements it asks whether enterprise customers require AI disclosures, impact assessments, or AI-specific DPA (data processing agreement) terms.

It also poses a practical calibration question: "Some teams are in full compliance mode for one or more AI-specific regimes; others are focused primarily on contract commitments from enterprise customers. Where are you on that spectrum?" The lawyer can place his team toward the contract end. The interview writes what it learns into the plugin's config, which the plugin's other skills read.